The Enterprise plan is the one Anthropic recommends for registered investment advisers (RIAs) who use Claude for Financial Advisors, its suite of connectors and workflow skills for advisory practices. Anthropic gave a specific reason in the announcement first published on September 14, 2026: Enterprise includes the audit logs that support recordkeeping. The statement is worded as a recommendation for these firms.